Some responses are discarded instead of being saved to the history. In Anthropic's example Python loop for async tools on the Claude Messages API, where slow calls get a running result first and their outcome later, this happens to a response that neither calls tools nor ends Claude's turn. The loop doesn't add it to `messages`, and it stops there. A response that stopped on `max_tokens` falls into this category.